**Some colleagues now have Cowork's features inside claude.ai chat. I assumed the Claude Enterprise Analytics API files that under `chat`. Correct?**

Mostly not. That experience is called Chat and Cowork unified, and most of its activity is reported under its own product value, `chat_cowork_unified`, instead of `chat` or `cowork`.

In user activity and in skill, connector, and plugin usage, look for the `chat_cowork_unified_metrics` object. In activity summaries, three fields count its active users:

- `chat_cowork_unified_daily_active_user_count`
- `chat_cowork_unified_weekly_active_user_count`
- `chat_cowork_unified_monthly_active_user_count`

The word "most" matters here, since some activity from these users, such as voice mode, can still be reported under chat or Cowork. On deployments that do not offer Chat and Cowork unified, these fields are left out of the response.